# Two gates between a Claude Managed Agents job and the web

In Claude Managed Agents, an *agent* is the stored definition of model, system prompt and tools, and an *environment* is the configuration for the sandbox where a session runs. A job reaches a website only when both permit it.

The first gate is on the agent. Each built-in tool can be switched individually in the `configs` array of the `agent_toolset_20260401` entry. A coding job typically carries `{ name: "web_fetch", enabled: false }`. A job that looks up live prices needs the opposite setting, shown here in TypeScript:

```typescript
{
  type: "agent_toolset_20260401",
  default_config: { enabled: true, permission_policy: { type: "auto" } },
  configs: [
    { name: "web_fetch", enabled: true },
    { name: "web_search", enabled: true },
  ],
}
```

The second gate is the environment's networking mode. With `limited`, the two web tools contact only hosts named in `allowed_hosts`. If no host is named, a search yields no result and a fetch yields no page, even with both tools enabled. Naming a host also opens it to the sandbox itself.

Some jobs cannot name their sites beforehand. For those, the other mode is `unrestricted`, which gives full egress to the whole sandbox, not merely to `web_search` and `web_fetch`. That choice belongs to the user, made with the warning in view, and secrets and sensitive files should be kept out of such a sandbox.

A competitor-pricing report shows why both gates matter. Its starter rubric, a Markdown list of criteria meant to be tuned, asks for prices current as of the run date, with each row saying where it was read, and a source URL for every claim. It also asks for a single `report.md` in `/mnt/session/outputs/`, a summary table with one row per competitor, and no placeholder text, TODOs or empty sections. The first two criteria depend on live pages.